Guessing which day a stoppage belongs to moves output between days. For that reason the `daily-production-report` skill in the claude-for-manufacturing plugin does not guess: under the plugin's downtime record contract, a row that cannot be attributed to a day because `production_day` is absent is blocked. The block applies to that row. Rule 4 of the shared contract rules produces the same outcome for a row whose start timestamp lacks a time zone or is unresolved, which concerns the `started_at` field.